An alert at a smart-thermostat support service says only "bad request from safety tooling." The engineer who picks it up needs to know where to begin.

With a 400 error from the Safety Cases API, the first question is how far it spreads.

If every request returns 400, two things need confirming: the Compliance API is on, and each request sends the `anthropic-version` header.

If the 400 comes from a message read, which is a request to read a flagged message, the answer is in `error.details.error_code`. The code `cmek_key_disabled` means that the customer-managed key refused the read, `storage_bucket_unreadable` means that the bucket refused it, and `customer_storage_refusal_unattributed` means that one of the two did, so both need checking. The engineer fixes the cause, tries again, and contacts the Anthropic account team if that error continues.